**Q: I have a customer review this afternoon, and what I need to know is scattered across email, chat and a shared doc. Can Claude Cowork pull it together? And what happens if it can't get into one of them?**

Anthropic's Claude Cowork product guide covers this case. In its example, a partnerships lead asks Claude Cowork to gather the most recent Gmail thread with a contact, the last two Slack exchanges, a shared Google Doc and calendar notes from the previous meeting, and to produce a one-page prep doc. The result threads together the relevant context from each place and links back to the originals. As for access problems, the guide says Claude Cowork will tell you if any source was inaccessible, for example if Gmail isn't connected yet.